**I've been debugging for years and mostly go on instinct. How does the Superpowers plugin structure the process?**

Superpowers, a plugin for Claude Code, uses a systematic debugging methodology with four phases: root cause investigation, pattern analysis, hypothesis testing and implementation. The first phase carries a firm requirement. Root cause investigation has to happen before any fixes are made, so changing the code is not allowed to be the opening move. For someone used to trying a quick patch and seeing whether it sticks, that requirement is the main difference. The Claude marketplace listing counts this four-phase method among the disciplined practices that the plugin enforces.